**`mcp_servers` alone does not make a valid agent**

`mcp_servers` declares Model Context Protocol (MCP) servers for an agent in Claude Managed Agents (beta), but a declaration is only half of the setup. For a server named `github`, the `tools` array must also contain:

```json
{"type": "mcp_toolset", "mcp_server_name": "github"}
```

Without it the server is unreferenced, and the API rejects the agent definition. The check also runs in reverse: an `mcp_toolset` whose `mcp_server_name` matches no declared server is dangling and causes a rejection as well.